Amara wrote a helper that splits an incoming address on slashes to pull out a document's ID before looking it up. She is building a Model Context Protocol (MCP) server in Python and assumed this string handling was her job.

It is not needed. With a templated resource, a read-only MCP resource whose URI contains parameters, the MCP Python SDK parses the parameters from the URI automatically and passes them to the function as keyword arguments. The name in the URI becomes the argument name, so `{doc_id}` arrives as `doc_id`:

```python
@mcp.resource(
    "docs://documents/{doc_id}",
    mime_type="text/plain"
)
def fetch_doc(doc_id: str) -> str:
    return docs[doc_id]
```

Amara can delete her helper and name the function's argument after the placeholder in the URI.